**Q: How do I deploy the Cloudflare Worker sandbox demo from claude-quickstarts when I don't have a webhook secret yet?**

Use any placeholder for the webhook secret at first. After the one-time setup that creates the self-hosted environment, the deploy sequence in anthropics/claude-quickstarts is:

```sh
cd cloudflare-worker
npm install
# put the env_... ID from the setup step into wrangler.toml as ANTHROPIC_ENVIRONMENT_ID
npx wrangler secret put ANTHROPIC_ENVIRONMENT_KEY
npx wrangler secret put ANTHROPIC_WEBHOOK_SECRET    # any placeholder for now
npx wrangler deploy
```

The environment ID goes into `wrangler.toml`, while the environment key and webhook secret are stored as Wrangler secrets. The last command prints the Worker's URL, in the form `https://self-hosted-sandbox-worker.<you>.workers.dev`. You set the real webhook secret later, once the Console issues it for that URL.